**Moving the second attempt out of the app**

Retrying a declined request in app code means detecting the refusal, picking another model and paying for a second round trip while the user waits. The Claude Messages API can absorb that work. If a safety classifier declines and the refusal's category isn't one of the excluded ones, the API runs the identical request on a fallback model inside the original call and returns a single response. This beta capability is named server-side fallback, and each request that uses it sends the `server-side-fallback-2026-07-01` beta.